The **Plugins** tab in the Claude Code VS Code extension, reached by typing `/plugins` in the prompt box, has a toggle on each plugin's row for turning that plugin off. When the project's shared `.claude/settings.json` is what turns the plugin on, the extension asks before acting. **Disable for me** switches it off only for you, while **Disable for everyone** changes the shared file.